Only dinner bookings appear in the tests for a restaurant-reservation bot on the Claude API, with no lunch or group events. A consultant brought in to audit the eval is ready to call this a mistake. What he cannot see is that the restaurant launches dinner service first and the tests were due within days.

The person who built an eval almost always has context that an outsider lacks: a constraint, a deadline or a deliberate trade-off. The audit's purpose is to surface things worth a second look, not to grade their work. Findings therefore work best as observations and suggestions. The consultant writes, "One thing that can cause trouble here is that all cases are dinner bookings, so scores may not carry over to lunch. You might consider adding lunch cases." The author then decides.